For a week, a 3D-printing troubleshooting bot on Claude Haiku 5.5 logged where its chat history changed between requests. The developer now wants to quote that count as the total reasoning at risk.

The count is a minimum. It comes from a record-only pass of the preserved-thinking check, which compares each replayed `thinking` block with the conversation that produced it. Sending the preserved-thinking header with the `drop_block`/`error` field unset yields `thinking_mismatch_allowed` entries, and those are a lower bound on what `drop_block` would remove.

Run that pass first, since it finds edits without changing what the model receives. Then replay a test slice with `drop_block`, expecting that it may remove more blocks than were logged. On the 5.6 models, Claude Fable 5.2, Claude Mythos 5.2, and Claude Mythos 5.1 (Claude API, Vertex, Foundry), the header alone still gets a 400 on a mismatch.